Adspirer Social Ads is a listing in the Claude marketplace, found at claude.com/marketplace/plugins/adspirer-social-ads-connector, and it can be added to Claude from that page. It is a paid social advertising agent that covers two ad platforms: Meta Ads, meaning Facebook and Instagram, and TikTok Ads. Its listing describes it as "an AI performance marketer" that "works like a member of your team."